**`output_tokens` on `AssistantMessage` versus `ResultMessage`**

`output_tokens` appears in the `usage` object of two Claude Agent SDK message kinds, and the values differed in one run of the Claude Cookbook notebook "Hosting your agent" (May 22, 2026, Python SDK, `claude-sonnet-4-6`). In the request sent after the Docker container restarted, the streamed `AssistantMessage` holding the reply showed 0. The closing `ResultMessage` reported 447, and it also gave the run's `total_cost_usd`.

```
AssistantMessage: "output_tokens": 0
ResultMessage:    "output_tokens": 447
```